**Unofficial MCP extensions**

Unofficial extensions are Model Context Protocol (MCP) extensions that MCP governance does not recognize. SEP-2133 (created 2025-01-21) said they may be introduced and governed by developers outside the MCP organization. The proposal itself defined only official and experimental extensions, and it stated that externally maintained extensions would likely come at a later stage. SEP-2133 has reached Final status and is a historical record, so the current MCP specification is the place to check present requirements.